Claude Fable 5.2 has a base price of $8 / MTok for input and $40 / MTok for output, where MTok stands for one million tokens. Output tokens thus cost five times as much as input tokens on this model. Requests sent through the Batch API receive a 50% discount that covers input and output alike, which works out to $4 per million input tokens and $20 per million output tokens for Claude Fable 5.2.